**Q: An optional tool argument is marked with `x-mcp-header`, but this call leaves it out. Should my MCP client send an empty header, or maybe the word "null"?**

Neither. Leave the header out entirely. SEP-2243, the MCP proposal created 2026-02-04 for the Streamable HTTP transport, covers two cases in the same way: the parameter's value is `null`, or the parameter is not in the arguments at all. In both, the client MUST omit the `Mcp-Param-{Name}` header, and the server MUST NOT expect it.

For example, if `priority` is marked `"x-mcp-header": "Priority"` and a `tools/call` request passes no `priority`, the request carries no `Mcp-Param-Priority` header. SEP-2243 is Final and kept as a historical record, so the current MCP specification decides present requirements.